A Slack admin may find that Claude joined a channel, no inviter is listed, and nobody can explain it. In a Claude Tag workspace the cause is one of a few paths: a member chose **Add to channel**, chose **Approve and post**, or picked a channel in a suggestion message, or the channel's name matched an auto-join pattern set by a Claude organization Owner. The Claude app doesn't otherwise join channels by itself. The trigger is hard to see because the button press and the matched pattern are both absent from Slack's audit log, which attributes the join to the Claude app.